An engineering manager has inherited a rotation that includes an AI teammate in the incident channel. Before the first weekend he wants to know what it does all week and whether it can touch production.

`ONBOARD.md` in Anthropic's oncall-kit gives four duties for the Claude on-call agent. It watches the alert channels, posts a first-pass diagnosis when an alert fires, keeps the incident log, and writes the Monday handoff. The agent is read-only. It never deploys, reverts, restarts or flips anything: it proposes and humans act.

Its behavior comes from markdown files in the repository, namely the playbooks and the policy, and every change to them goes through a pull request. If the manager wants the agent to behave differently, the route is a pull request against those files.